Just-in-time context retrieval, in which an agent writes findings to files and loads them only when needed, is open to every Claude model. An agent on `claude-sonnet-4-6` can work this way, and so can one on `claude-opus-5-5` or `claude-opus-4-5-20251101`. Each does so through the Messages API, using the memory tool, whose status on that API is Available for all models.